An engineer on a ski resort's lift-pass system has turned off page downloading for his agent and assumes that searching online is covered by the same line. A reviewer notices that only one setting was written.

Claude Managed Agents configures the two web tools separately, and the Go SDK gives each its own variant of `anthropic.BetaManagedAgentsAgentToolConfigParamsUnion`. `OfWebFetch` configures `web_fetch` and takes a pointer to `anthropic.BetaManagedAgentsWebFetchToolConfigParams`. `OfWebSearch` configures `web_search` and takes a pointer to `anthropic.BetaManagedAgentsWebSearchToolConfigParams`. Each is its own entry in the toolset's `Configs` slice:

```go
Configs: []anthropic.BetaManagedAgentsAgentToolConfigParamsUnion{
    {OfWebFetch: &anthropic.BetaManagedAgentsWebFetchToolConfigParams{Enabled: anthropic.Bool(false)}},
    {OfWebSearch: &anthropic.BetaManagedAgentsWebSearchToolConfigParams{Enabled: anthropic.Bool(false)}},
},
```

The engineer adds the missing entry. Either tool should be enabled only when the job as described needs the web, and this agent's job does not.